A recycling plant's developer wants to simplify the sorting-line tool server by accepting every request that comes in over the link from Anthropic. Scans from the public internet can't get through, which seems to settle the matter.

It settles one part. Anthropic restricts access to MCP tunnels in Claude Enterprise, and that stops callers on the internet. Two threats survive the restriction. A system positioned between Anthropic and your proxy can drop traffic, and it can send requests of its own to the proxy. The TLS session, which encrypts the hop from Anthropic to the proxy, doesn't prove that a request comes from Anthropic.

Each MCP server must therefore authenticate its callers. The developer keeps the check in the sorting-line server by requiring OAuth, the layer that blocks unauthorized use of MCP tools by traffic that has reached the server.